A claude-desktop-buddy character pack supplies a custom GIF pet for Anthropic's desk pet device. It is a folder with `manifest.json` and 96px-wide GIFs, and the whole folder must fit under 1.8MB. The manifest has a `name`, a `colors` object of hex values and a `states` object that maps seven states to GIF files. A working example is in `characters/bufo/`.

```json
{
  "name": "bufo",
  "colors": {
    "body": "#6B8E23",
    "bg": "#000000",
    "text": "#FFFFFF",
    "textDim": "#808080",
    "ink": "#000000"
  },
  "states": {
    "sleep": "sleep.gif",
    "idle": ["idle_0.gif", "idle_1.gif", "idle_2.gif"],
    "busy": "busy.gif",
    "attention": "attention.gif",
    "celebrate": "celebrate.gif",
    "dizzy": "dizzy.gif",
    "heart": "heart.gif"
  }
}
```